A `workflow_run.status_idle` event carries `workflow_run_id` and tells a Claude Managed Agents (beta) client that this dynamic workflow run was paused. The paused state's name is `idle`. Reaching the session budget is one cause of such a pause, but the event gives no reason, so the client can't read the cause from it. A pause that follows an interrupt might not send `workflow_run.status_idle`.